`hasClosingReference`, in `src/github.ts` of the Sentry autofix quickstart (anthropics/claude-quickstarts), mirrors two external rules: Sentry's parser (`src/sentry/utils/groupreference.py` in getsentry/sentry) and GitHub's keyword rule. Sentry's reference span runs through plain words and newlines until it meets punctuation. Text that the host server writes into a pull request therefore uses the verbs fix, close and resolve exactly once, in the line below, where the short ID is the Sentry issue's identifier (such as SHOP-1A) and the line ends with a period.

```
Fixes <SHORT-ID>.
```